"Why does directory sync count as a pass when it says Off?" asks a manager at a car-rental company, looking at an internal page that lists Claude security controls with only a pass or fail mark.

The page hides the reason. Each `controls[]` entry in a Compliance API Security posture response has nine fields: `id`, `display_name`, `section`, `setting_name`, `status`, `rating`, `current_value`, `desired_state` and `attestation`. The `rating` is the result, and it follows from `status`, which gives the reason for that result.

```json
{
  "id": "directory_sync_enabled",
  "status": "failed_check_accepted_risk",
  "rating": "passed",
  "current_value": "Off",
  "desired_state": "On"
}
```

In this excerpt the automatic check fails, but an accepted risk is in effect, so the status `failed_check_accepted_risk` has the rating `passed`. Several statuses share that rating. Showing `status` in a column beside `rating` answers the manager's question directly on the page.